**Why a coding tool should check how a response stopped**

Suppose a code assistant sends Claude Fable 5.1 a routine programming task and the request is declined. Nothing harmful was asked, yet this outcome is possible, because the model runs safety classifiers that sometimes flag benign coding work by mistake. Such a mistake is called a safeguard false positive. In the Claude API it carries the same signal as any other classifier decline on Claude Fable 5.1: the response's stop reason field reads `stop_reason: "refusal"`.